A team building a meal-planning assistant suspects that Claude loses its earlier reasoning partway through long chats. They had been parsing responses for clues, but their gateway reshapes what comes back.

On Claude models with preserved thinking, such as Claude Fable 5.2, each `thinking` block is bound to the system prompt, tools and messages that preceded it, so editing an earlier turn invalidates it. The dependable way to detect such an edit is to diff consecutive requests, as the `prefix_diff.py` script does. It reads only what the application sent, so the shape of the response does not matter.

Three Claude API surfaces then confirm and explain the finding. From most to least reliable, they are the `input_transformations` response field, the unpublished `anthropic-thinking-prefix-mismatch` diagnosis header, and the 400 message returned when `prefix_mismatch_behavior` is `"error"` (beta header `thinking-binding-controls-2026-08-01`).